A research assistant bot that Hana wrote for her lab uses a `while (true)` loop to run whatever tools Claude requests. She worries that one question could keep it calling tools with no end, and she wants a ceiling.

The TypeScript client in the Model Context Protocol (MCP) tutorial "Build an MCP client" (docs version 2026-07-28) has one. Each Messages API response carries a `stop_reason` that says why Claude stopped. When the value is `tool_use`, Claude wants to call tools, so the client runs them and continues the loop for up to `MAX_TOOL_TURNS` rounds, a constant that the client defines. At the limit, it adds a notice to its output and leaves the loop without running further tools:

```typescript
if (turn === MAX_TOOL_TURNS) {
  finalText.push(`[Stopped after ${MAX_TOOL_TURNS} tool-use turns]`);
  break;
}
```

Here `finalText` is the list of strings shown to the user.